**Troubleshooting the Anthropic Go SDK: four common questions**

**"I can't find the Agent SDK package for Go."** It is not yet available for Go. What the Go SDK does provide is the Claude API and, as a beta feature, tool use by way of `BetaToolRunner`.

**"My API key isn't scoped to one workspace. How do I say which workspace I mean?"** Send the workspace id in a header when constructing the client. The header name is `anthropic-workspace-id`, and `option.WithHeader` attaches it:

```go
client := anthropic.NewClient(option.WithHeader("anthropic-workspace-id", "wrkspc_..."))
```

**"This client has to use a particular key that I pass in from code."** Injecting a specific key is the one case that `option.WithAPIKey` is meant for:

```go
client := anthropic.NewClient(option.WithAPIKey("your-api-key"))
```

When no specific key has to be injected, leave this option out.

**"I sent a message but don't see how to get the answer as a string."** First confirm that the `err` returned by `client.Messages.New` is nil. The response then holds content blocks, which are typed pieces of the reply, in `response.Content`. Walk through them, convert each with `AsAny()`, and switch on its type; blocks of type `anthropic.TextBlock` expose their words in the `Text` field.

```go
response, err := client.Messages.New(context.Background(), anthropic.MessageNewParams{
    Model:     "claude-opus-5-6",
    MaxTokens: 16000,
    Messages: []anthropic.MessageParam{
        anthropic.NewUserMessage(anthropic.NewTextBlock("What is the capital of France?")),
    },
})
if err != nil {
    log.Fatal(err)
}
for _, block := range response.Content {
    switch variant := block.AsAny().(type) {
    case anthropic.TextBlock:
        fmt.Println(variant.Text)
    }
}
```